**A fresh sandbox on every request**

Two separate Claude API requests that use programmatic tool calling run in two different sandboxes by default, because a new one is created per request unless the client reuses an existing one. The feature, which lets Claude's code call your tools, has no container type of its own and shares those of code execution. To learn which sandbox handled a request, read the response's `container` field: it returns the `id` (for example `container_xyz789`) together with an `expires_at` timestamp. Note that `expires_at` is shorter than the 30-day container lifetime and doesn't report it.